For a Zoom Meeting SDK app running headless on Linux, the Zoom plugin's Linux reference supplies virtual audio devices through PulseAudio. The daemon is launched with `pulseaudio --start --exit-idle-time=-1`. After that, `pactl load-module module-null-sink` runs with `sink_name=virtual_speaker` for the speaker and with `sink_name=virtual_mic` for the microphone:

```bash
pactl load-module module-null-sink sink_name=virtual_mic sink_properties=device.description="Virtual_Microphone"
```

The partner-built plugin, found in anthropics/knowledge-work-plugins, collects these commands in a script called `setup-pulseaudio.sh`.